`onMixedAudioRawDataReceived(AudioRawData* data)` is the Zoom Meeting SDK callback that receives a meeting's mixed audio in the Linux transcription bot guide of the Zoom plugin (anthropics/knowledge-work-plugins). The bot's `TranscriptionAudioDelegate` class overrides it, reads the sample rate, channel count, buffer length and buffer from `data`, and passes all four to its transcription client.

```cpp
void onMixedAudioRawDataReceived(AudioRawData* data) override {
    uint32_t sample_rate = data->GetSampleRate();
    uint32_t channels = data->GetChannelNum();
    uint32_t buffer_len = data->GetBufferLen();
    char* buffer = data->GetBuffer();
    transcription_client.send_audio(buffer, buffer_len, sample_rate, channels);
}
```